**Delete Skill (Claude API, beta reference)**

Delete Skill is an endpoint of the Claude API, listed in the beta part of the API reference. It removes one skill, identified by its ID. The HTTP method is `DELETE` and the path is `/v1/skills/{skill_id}`, where `{skill_id}` is replaced by the unique identifier of the skill to remove.

```
DELETE /v1/skills/{skill_id}
```